**Should I key accounts on email with Sign in with Claude? And why does `sub` differ between staging and production?**

*I've always matched users by email. Also, the same teammate gets one `sub` in our test app and another in production. Is that a bug?*

That is expected. The ID token's `sub` claim is stable for one person within one OAuth app: each sign-in to that app yields the same value. Every other app gets a different `sub` for that person, and your own test and production apps count as separate apps.

Use `sub`, rather than the email address, to look up the account. After validating the ID token, search for an account with that `sub`, and if one exists, start your own session for the user. Sign in with Claude is a Beta Service, so behavior can change during the beta.